The current Claude tokenizer was introduced with Claude Opus 4.7. On it, 1M tokens corresponds to roughly 555k words, or about 2.5M Unicode characters. Models that came before this tokenizer fit more text into the same token count, about 750k words per 1M tokens. These approximate conversions help translate a 1M-token context window into an amount of text.